**Fields for an HTTP hook in Claude Code?**

*What's required and what's optional? Also, I run with the Bash sandbox enabled, if that matters.*

An HTTP hook is a Claude Code hook handler with `"type": "http"` that posts event data to a URL. It takes the fields common to all hook types (`type`, `if`, `timeout`, `statusMessage`, `once`) plus four of its own:

- `url`: required, the address that receives the POST request
- `headers`: optional, extra HTTP headers as key-value pairs
- `allowedEnvVars`: optional, the environment variables that may be interpolated into header values
- `onFailure`: optional, `"continue"` or `"block"`, requiring Claude Code v2.1.295 or later

The sandbox does matter. With the Bash sandbox on, add the host from your `url` to `sandbox.network.allowedDomains`.